`level_two_db` is the summary-indexed vector database in the Claude Cookbook retrieval augmented generation (RAG) guide published July 2, 2024. The Python code creates it under the name `anthropic_docs_v2` and loads the summarized chunks. Two separate evaluations follow: `evaluate_retrieval` reports precision, recall, mean reciprocal rank (MRR) and F1, while `evaluate_end_to_end` reports answer accuracy.

```python
level_two_db = SummaryIndexedVectorDB("anthropic_docs_v2")
level_two_db.load_data("data/anthropic_summary_indexed_docs.json")

avg_precision, avg_recall, avg_mrr, f1, precisions, recalls, mrrs = evaluate_retrieval(
    retrieve_level_two, eval_data, level_two_db
)
e2e_accuracy, e2e_results = evaluate_end_to_end(answer_query_level_two, level_two_db, eval_data)
```